**How much text can I write into a memory when I update it? And must I resend the text every time?**

The limit is 100 kB, which is 102,400 bytes. On the Claude API's beta Update a Memory endpoint (`POST /v1/memory_stores/{memory_store_id}/memories/{memory_id}`), the new text goes in the `content` body parameter as UTF-8. The maximum is stated in bytes, so measure the encoded size of your text rather than its character count.

```json
{"content": "The team deploys on Tuesdays."}
```

Resending is unnecessary. `content` is optional, and its type is string or null. When you leave it out, the stored content stays unchanged, which suits a rename-only update where you send just a new `path`.